To vary thinking and effort in an eval CLI whose only switch is `--model`, environment variables offer a light touch: unlike new flags, they leave the argument parser alone. A sweep runner sets them for each cell (one model and parameter combination), and a few added lines merge their values into the kwargs of the harness's LLM call. A grep for `litellm`, `anthropic`, `client.messages` or `completion(` locates that call. Only the agent-side call should be touched, which keeps the judge and the user simulator as they were. The method comes from the sweep guide of the eval-audit-and-sweep skill.